Claude can iterate on a backend change unattended when it has an automated way to tell whether the code is right. Tests supply that check: written first, they describe the intended behavior, and each failure shows Claude what still needs fixing. Because the task is self-contained, it needs no input from you after it starts. This tests-first method is test-driven development, and it is a good use of a cloud session in Claude Code, which runs remotely instead of on your machine.